**Blocking a directory's contents while still allowing `ls` and `cd` in Claude Code**

You may want Claude Code unable to open the files in `dist`, `build`, and `vendor` while commands like `ls dist` and `cd build` keep working. That requires deny rules matching the contents of each directory and leaving the directory itself uncovered. The pattern ending that does this is `/**/*`, used in place of `/**`, as in this `.claude/settings.json`, which also blocks generated files:

```json
{"permissions": {"deny": ["Read(./**/dist/**/*)", "Read(./**/build/**/*)", "Read(./**/*.generated.*)", "Read(./**/vendor/**/*)"]}}
```